**Ending a turn when a stop condition can never be met**

A Claude Code prompt hook that guards stopping normally keeps Claude working: a rejection sends the reason back to Claude and the turn goes on. If the condition is one that cannot ever be satisfied, the evaluating model has a way to say so, and Claude Code lets the turn end instead of returning the reason. The signal is `impossible: true`, sent together with `ok: false`. It is honored only for prompt hooks on `Stop` and `SubagentStop`; on other events, and in agent hooks, the field is ignored.